`context_management.applied_edits` is the array in a Claude API response that shows which context edits were applied to the request. Context editing, in beta with the `context-management-2025-06-27` header, clears older tool results or thinking blocks before the prompt reaches Claude. Each entry in the array names the strategy in `type` and adds statistics on the content and input tokens that were cleared. A response excerpt in JSON:

```json
{
  "context_management": {
    "applied_edits": [
      {
        "type": "clear_tool_uses_20250919",
        "cleared_tool_uses": 8,
        "cleared_input_tokens": 50000
      }
    ]
  }
}
```